**Python SDK: does `defer_loading` go inside `input_schema`?**

No, it goes beside it. For Claude's tool search tool, a deferred tool (one that loads into context only after Claude finds it by searching) is an ordinary tool dictionary with one additional top-level key. `defer_loading` is a sibling of `name`, `description` and `input_schema`:

```python
{
    "name": "get_weather",
    "description": "Get the weather at a specific location",
    "input_schema": {
        "type": "object",
        "properties": {"location": {"type": "string"}},
        "required": ["location"],
    },
    "defer_loading": True,
}
```

Pass this dictionary in the `tools` list of `client.messages.create`, along with a tool search entry such as `tool_search_tool_regex_20251119`. Leave the search entry itself non-deferred, since at least one tool has to load up front.